`anthropic.NewCacheControlEphemeralParam()` is the Anthropic Go SDK helper that builds a cache marker for Claude API prompt caching. Assigned to the `CacheControl` field of a system text block, it marks the system prompt for caching with the default TTL (time to live, the cache lifetime) of 5 minutes.

```go
System: []anthropic.TextBlockParam{{
    Text:         longSystemPrompt,
    CacheControl: anthropic.NewCacheControlEphemeralParam(), // default 5m TTL
}},
```

The helper is called with no arguments, and `longSystemPrompt` is the string holding the prompt text.